# Style guide for authors of internal MCP servers

Your server may be wrapped by a worker in a Claude Managed Agents self-hosted sandbox (beta, header `managed-agents-2026-04-01`). In that setup each tool's MCP `name`, `description`, and `inputSchema` map one to one onto a custom tool declaration on the agent. Tools written to the rules below need less repair by the team that declares them.

**Describe every tool.** The Managed Agents API requires a non-empty `description`. A Python integrator can fall back to `"description": tool.description or tool.name`, but then the description only repeats the name.

**Keep dots out of tool names.** A tool name is 1–128 letters, digits, underscores, or hyphens. Schema property names may also contain dots, and they stop at 64 characters.

**Publish self-contained schemas.** Reference keywords such as `$ref` are rejected wherever they appear in `input_schema`. If Pydantic or a similar generator moves nested models into `$defs`, those schemas have to be inlined before declaration.

**Avoid top-level combinators.** `oneOf`, `anyOf`, and `allOf` are rejected at the top level. Common keywords such as `title` and `additionalProperties` are accepted, as in this declaration:

```json
{
  "type": "custom",
  "name": "restart_service",
  "description": "Restart a named internal service.",
  "input_schema": {
    "type": "object",
    "title": "RestartService",
    "additionalProperties": false,
    "properties": {
      "service.name": { "type": "string" }
    },
    "required": ["service.name"]
  }
}
```

**Return content a tool result can hold.** Audio blocks, resource links, and other MCP content with no tool result equivalent surface as an error when the worker relays them.